`agent.tool_use` is the event type for an agent's tool calls in a Claude Managed Agents (beta) session stream. Its `name` identifies the tool, for example `web_search`, `web_fetch` or `write`, and its `input` holds the call's arguments. For a `write` call, `ev.input["file_path"]` is the file being written and `ev.input["content"]` is the text that goes into it. The Python SDK example below prints the length of a file named `brief.md`.

```python
with client.beta.sessions.events.stream(session.id, betas=["managed-agents-2026-04-01"]) as stream:
    for ev in stream:
        if ev.type == "agent.tool_use":
            if ev.name == "write" and ev.input["file_path"].endswith("brief.md"):
                print(len(ev.input["content"]))
```